**What comes back after creating a memory on Amazon Bedrock**

A successful call to the beta Create a Memory endpoint of the Claude API on Amazon Bedrock answers with a description of the new text document in its memory store. The example response has the identifiers `id`, `memory_store_id` and `memory_version_id`, the timestamps `created_at` and `updated_at`, the location `path`, and `type` with the value `"memory"`. For the text it has `content_sha256`, `content_size_bytes` and `content`, the last being `null` when the response uses `view=basic`. This returned object is a `BetaManagedAgentsMemory`.